**Managing regions through Zoom's Contact Center API**

Adding a region takes a POST to `/contact_center/regions`, which the Zoom Contact Center API calls `CreateARegion`, and seeing the existing ones takes a GET to that path, called `ListRegions`. An individual region lives at `/contact_center/regions/{regionId}`. Editing it is a PATCH (`UpdateARegion`), removing it is a DELETE (`DeleteARegion`), and fetching it is a GET (`GetARegion`). The base URL for each request is `https://api.zoom.us/v2`.